Work that spans many Claude Code cloud sessions doesn't have to be launched and tracked by hand. Claude can start the sessions and keep track of them when the work is set up as a project. Before relying on one, check each repository its threads will clone, because the Claude GitHub App has to be installed on all of them. Connecting GitHub through `/web-setup` instead of the app doesn't remove that condition.